**Q: Should every trace my analyzer cites in a Claude eval hill-climbing proposal come with a clickable report link?**

Only when the full viewer built `report.html`; leave the link out if the lite report builder produced it. Two things are always required from the analyzer subagent for each trace cited as evidence: the relevant lines quoted verbatim, and the trace file path.

```
<vN>/traces/<case_id>_rep<k>.json
```

With a full-viewer report, it also appends the deep link, which opens that exact rep (repeat run of the case) in one click:

```
report.html#tab=transcript&ex=<case_id>&cmp=<vN>&rrep=<k>
```

Here `<vN>` is the round's directory, `<case_id>` the eval case and `<k>` the rep number. Cited traces come from the train split only.